At the end of a trial, an inventory-forecasting service wants to stop charging a wholesaler's Claude organization. The developer has the wholesaler's profile ID but suspects they connected again after the original IDs were saved.

For Linked billing, part of the Claude Platform OAuth beta, the Claude API's unlink endpoint covers this. Send `POST /v1/user_profiles/{id}/unlink` to `api.anthropic.com` as your operator service account, with the beta header `user-profiles-search-2026-08-30` and your app's client ID in `oauth_app_id`:

```json
{"oauth_app_id": "clid_01ABcDeFgHiJkLmNoPqRsTuV"}
```

It ends every connection of your app on that user profile. A connection is the record tying a customer's Claude organization to the profile. These are the same connections that a revocation request to `auth.claude.com` with `user_profile_id` ends, including one made after you stored your IDs. The response has `revoked_connection_ids`, which is empty if no connection was active.